**`ecdh-sha2-nistp521` and Claude Desktop SSH remote sessions**

`ecdh-sha2-nistp521` is the SSH key exchange that a host must offer for Claude Desktop SSH remote sessions, where the Claude Code engine runs on a remote machine. The same requirement applies to any jump host used to reach it. Servers that offer nothing but `diffie-hellman-*` key exchanges are a problem, because Claude Desktop refuses to connect to most of them.